The editorial channel at a small publishing house relied on the earlier Claude in Slack app. Now every `@Claude` mention there returns a retirement notice, and editors have started pasting drafts elsewhere for help. Tomás, who administers the organization's Claude account, needs Claude answering in that channel again.

The channel is still on the Legacy version, where Claude Tag doesn't answer mentions. Tomás moves it off Legacy in the Claude Tag admin settings. He opens the channel's page under **Claude's access > Channels** (`https://claude.ai/admin-settings/claude-tag?access=channels`), goes to its **Advanced** tab, and sets **Claude Tag version** to **New**.

One more setting can matter afterward. If a freelance editor joins the channel as a Slack guest, or the channel is shared with another company through Slack Connect, the guest setting then decides whether Claude answers there.